**Claude apps gateway: the device-verification page**

The device-verification page of Claude apps gateway is the `/device` page where a developer types the `user_code` while signing in from the Claude Code CLI. It enforces two protections: POST requests must be same-origin, and a per-IP rate limit applies per RFC 8628 §5.1. The page belongs to the RFC 8628 device grant used between the CLI and the gateway. The gateway's per-IP limits on device-grant endpoints apply only to the sign-in flow, not to inference.